**Q: Go SDK method for org activity summaries? Need the endpoint and return type.**

The method is `client.Beta.Organization.Analytics.Summaries.List`, a beta method in the Anthropic Go SDK. It calls GET /v1/organizations/analytics/summaries. You pass a `context.Context` and a query of type `anthropic.BetaOrganizationAnalyticsSummaryListParams`, and you receive `*pagination.PageCursor[anthropic.BetaAnalyticsSingleDayActivitySummary]` along with an error.

```go
// query is an anthropic.BetaOrganizationAnalyticsSummaryListParams
summaries, err := client.Beta.Organization.Analytics.Summaries.List(ctx, query)
```

Two names are easy to mistype. The resource is plural, `Summaries`, but the params type uses the singular `Summary`. The item type inside the page is `BetaAnalyticsSingleDayActivitySummary`, with `SingleDay` in the middle of the name. `List` is the only method on this resource.